Teams running agents through Amazon Bedrock, Claude Platform on AWS, or Claude Models on Google Cloud (Anthropic managed) can show response text as the model writes it, as can teams calling the Claude API directly. All four platforms offer this in beta. The capability is called event deltas, part of Claude Managed Agents, and a stream connection opts in to it with the `event_deltas[]` query parameter.